When a lawyer's enforcement posture changes, the practice profile behind Anthropic's IP Counsel (ip-legal) plugin can be rewritten through a new interview. The user is supposed to see a diff first, and only afterward is the old profile overwritten. Asking explicitly to redo setup starts this process, and so does passing the `--redo` flag. The re-interview and the diff-before-overwrite rule are both set out in the plugin's `cold-start-interview` skill, invoked as `/ip-legal:cold-start-interview --redo`.